A cluster with three environments needs three log checks before self-hosted Claude Managed Agents is upgraded from 0.16.0 or earlier on Kubernetes. The goal is a list of sessions, deleted or lost in a restore, whose `/workspace` volumes could be erased permanently. Swap the namespace `cma` for each environment's own namespace in turn:

```bash
kubectl -n cma logs deployment/cma-dispatcher --since=6m \
 | grep "could not check the claim's session" | grep "403 Forbidden"
```

The log being read belongs to the dispatcher, which is the component that manages the sandboxes of an environment.